Marcus coordinates volunteers at a food bank and keeps names, shifts and pickup routes in rows and columns. He has seen that Vani can be connected to Claude for diagrams, and he wonders whether the connection has anything for record-style data as well.

It lists four database tools. On its Claude marketplace page, the Vani by Zoho plugin names these among its tools, the actions it offers once Vani is connected to Claude:

```
createDatabaseTable
createDatabaseTableColumn
createDatabaseTableQuery
createDatabaseTableRecord
```

The names point to a table, a column, a query and a record, which line up with what Marcus has in mind: a volunteer table, a column for shifts, a record per person, and a query over them. The listing shows the tool names without their parameters. It also names a separate tool, `createTable`, which is distinct from `createDatabaseTable`.